# Worked example: an MCP tool call that needs more input

In Model Context Protocol (MCP) version 2026-07-28, a tool is something a server exposes for language models to invoke, such as a database query, an API call or a computation. Each tool has a unique name and schema metadata. Here a client has called `get_weather` for New York using JSON-RPC `id` 2.

The server needs more input before it can finish, so it replies with an `InputRequiredResult`. Servers MAY respond this way under the multi round-trip requests mechanism:

```json
{
  "jsonrpc": "2.0",
  "id": 2,
  "result": {
    "resultType": "input_required",
    "inputRequests": {
      "github_login": {
        "method": "elicitation/create",
        "params": {
          "mode": "form",
          "message": "Please provide your GitHub username",
          "requestedSchema": {
            "type": "object",
            "properties": {
              "name": { "type": "string" }
            },
            "required": ["name"]
          }
        }
      }
    },
    "requestState": "eyJsb2NhdGlvbiI6Ik5ldyBZb3JrIn0..."
  }
}
```

The request named `github_login` asks, in form mode, for a string called `name`. With the answer `octocat`, the client retries:

```json
{
  "jsonrpc": "2.0",
  "id": 3,
  "method": "tools/call",
  "params": {
    "name": "get_weather",
    "arguments": { "location": "New York" },
    "inputResponses": {
      "github_login": {
        "action": "accept",
        "content": { "name": "octocat" }
      }
    },
    "requestState": "eyJsb2NhdGlvbiI6Ik5ldyBZb3JrIn0..."
  }
}
```

The answer goes in `inputResponses` under the `github_login` key. Because the server supplied `requestState`, the client sends it back. The `id` moved from 2 to 3, since the retry MUST use a different `id` than the initial request.

One piece is absent from the retry only to keep it short: the `_meta` request metadata (`io.modelcontextprotocol/protocolVersion`, `io.modelcontextprotocol/clientInfo` and `io.modelcontextprotocol/clientCapabilities`). Every request, a retry included, MUST carry the required `_meta` fields.